Discord Messages Skills by Automations.app is a plugin listed in the Claude marketplace. It offers independent writing skills that Automations.app developed for use with Discord. According to its listing, the plugin is not affiliated with, sponsored by, or endorsed by Discord. The name Discord identifies the platform that the writing is meant for, while Automations.app is the developer.